Every night a used-car marketplace runs dealer descriptions through a step that pulls out make, model, year and mileage. Extra commentary or unrequested fields break the import that follows, so the developer wants a model that does what the prompt says and adds nothing.

Claude Opus 4.8 on the Claude API fits this job. It interprets prompts literally and explicitly, particularly at lower levels of the effort parameter, the setting that trades capability for speed and cost. It does not infer requests that were never made. The benefit is precision and less thrash, and it generally performs better for API use cases with carefully tuned prompts, structured extraction, and pipelines where predictable behavior matters.

The same literalism puts a duty on the prompt. If the marketplace also wants miles converted to kilometers, the developer has to ask for that conversion in words.